A QA lead, Oren, reads a suggested security patch from CI whose notes say the tests could not run. He asks why the agents did not find another way to test.

The ci-review skill, run by the GitHub Action of the Claude Security plugin for Claude Code, rules that out. It has Claude tell each patch-generator and patch-verifier agent what the job lets them run. The project's documented test command is worth one try. A refused command is not retried in another spelling or tool. No ad-hoc probe is run, such as `python3 -c`, `pip` or a hand-written harness. The agents report what could not run and judge by reading.

The skill also tells Claude to hold its turn through every dispatched agent, because "nothing wakes an unattended session that ends its turn."